**Worked example: a nightly research job that later needs a URL**

A small team uses the Claude Cookbook's Python research agent, built with the Claude Agent SDK, to produce a summary every night.

**Stage one: no server.** The job sends one prompt, one process answers, and the process exits. This is the ephemeral session pattern (pattern 1 in the hosting guide, tier 1a in the Cookbook's hosting notebook). The team runs the container from cron. A queue worker would serve equally well, and any host will do.

**Stage two: an internal tool.** Colleagues want follow-up questions, so the team runs the agent as a server on one Docker host that it operates. Compose restarts the container, and a bind mount preserves `/data`, where sessions are stored. Docker suits this stage, as it does the dev loop, single-tenant apps and batch jobs, because a manual restart is acceptable and nobody outside the network calls the agent.

**Stage three: an outside caller.** Someone off that machine needs a URL, which is one signal to move up from Docker (the other is that restarting by hand becomes unacceptable). Modal is the notebook's next tier, but the team prefers Fly Machines and reuses the Dockerfile. From `claude_agent_sdk/`:

```bash
fly launch --dockerfile hosting/Dockerfile --no-deploy
fly volumes create data --size 1
fly deploy
```

Sessions persist once storage is mounted at `/data`.

**Later.** Should the team climb to Kubernetes, the top of the Docker, Modal, Kubernetes ladder, migration ends there. The remaining work is tuning autoscaling, multi-region routing and durable session stores.